Defense Access in the Cyber Verification Program (CVP) requires an organization to attest to two security controls: multi-factor authentication (MFA) and API keys replaced at least every seven days. The requirements tighten on February 28, 2027. From that date, Defense Access also requires phishing-resistant MFA and no longer allows static or long-lived API keys. A participant that hasn't met the updated requirements by then has its CVP access turned off until it does. Anthropic recommends moving to Workload Identity Federation now.